# Recipe: Pricing Dropped Reasoning in Score and Tokens

Use this when a Claude API harness edits earlier turns and you want to know what the resulting loss of reasoning costs. It applies to models with preserved thinking, such as Claude Fable 5.2, Opus 5.5+ and Claude Haiku 5.5, where a `thinking` block is valid only if the conversation before it comes back unchanged.

1. **Leave the harness untouched.** This run is Arm 2 of the three-arm eval protocol and measures the code before any fix.
2. **Turn on `drop_block` in the eval runner's configuration.** Invalidated reasoning is then dropped and the request does not fail. Production code never carries the setting for this experiment.
3. **Save `input_transformations` from every response.**
4. **Count distinct blocks per conversation.** A stale block reappears on each later request, so resolve each entry's `path` to the block you sent and key it by `signature` (`data` for `redacted_thinking`).
5. **Join the counts to each conversation's eval score and token usage.**

The Python below works on the runner's own joined records. The field names are yours, and both groups are assumed to be non-empty.

```python
from statistics import mean

lost = [r for r in rows if r["dropped_blocks"] > 0]
kept = [r for r in rows if r["dropped_blocks"] == 0]

score_gap = mean(r["score"] for r in kept) - mean(r["score"] for r in lost)
token_gap = mean(r["tokens"] for r in lost) - mean(r["tokens"] for r in kept)
```

The two gaps show whether conversations that lost thinking scored worse or spent more tokens, and how large the difference is.

Keep the runner configuration for later. Arm 3 also runs with `drop_block`, but against the harness after the migration fixes.